**Choosing a Tool in the Files.com MCP Connector: Bundles, Automations, Servers and Logs**

The Files.com MCP connector links a Files.com site to Claude. Its listing in the Claude marketplace claims that the connector makes business-critical files easy to find, access, upload, organize and share directly from an AI workflow. The work is done through named tools, and each name gives an action followed by the object that it applies to. This guide matches a task to a tool name for the objects called bundles, automations, remote servers and logs.

**If the task concerns a bundle itself,** the names to look for are `Create_Bundle` for making one, `Find_Bundle` for locating one and `Delete_Bundle` for removing one.

**If it concerns a bundle recipient,** the listed tool is `Create_Bundle_Recipient`.

**For a bundle notification,** three tools follow the same pattern as the bundle tools: `Create_Bundle_Notification`, `Find_Bundle_Notification` and `Delete_Bundle_Notification`.

**When the subject is an automation,** the choice is between two actions. `Find_Automation` carries the Find action and `List_Automation` carries the List action.

**A remote server** is the object of `Find_Remote_Server`.

**Where a log is wanted,** the two names differ by the kind of log. `List_Action_Log` is named for the action log, and `List_Api_Request_Log` is named for the API request log.

Of the twelve tools in this guide, seven have Bundle in their names, and the other five begin with Find or List.